**Attachments are filled in, but `report.html` displays none of them. Bug? (claude-api skill eval)**

Probably not a bug. Check which builder produced the report. `build-report-lite.mjs` is always extracted with the claude-api skill, while the full viewer, `build-report.mjs`, is not extracted and is usually absent. The lite report renders no artifacts at all. It links each case's trace file, and you open the paths named in the `ref` fields directly.

That doesn't make the attachment entries pointless or change how you write them. Keep every `ref` relative to the flow root, the `.claude/hillclimb/<flow>/` directory, whichever builder runs. A value like `baseline/out/case_3.html` then serves a person opening the file by hand as well as the full viewer, which renders it when that builder is available.